The `market-researcher` managed-agent template in Anthropic's anthropics/financial-services repository is deployed from its own directory, `managed-agent-cookbooks/market-researcher`, in two steps. First export three environment variables, `ANTHROPIC_API_KEY`, `CAPIQ_MCP_URL` and `FACTSET_MCP_URL`, and then run the repository's deploy script with the template's slug as its argument:

```bash
export ANTHROPIC_API_KEY=sk-ant-...
export CAPIQ_MCP_URL=... FACTSET_MCP_URL=...
../../scripts/deploy-managed-agent.sh market-researcher
```